**Q: My understanding is that people using Claude Desktop on our third-party cloud won't get any in-app notice before their idle sessions are removed on December 17. Do I have that right?**

You do. Anthropic's changelog entry of November 3, 2026 states that "Users see no warning in the app." The deletion follows the end of Suspend session deletion (`sessionRetentionHold`), a setting in Claude Desktop on third-party clouds that version 4.16336.0 and later ignore from 12 pm PT on December 17, 2026. If an admin who uses the setting has not acted by then, the idle sessions it kept are deleted for good, and nothing in the app alerts the users. The admin can keep the sessions by setting all three retention periods to 3,650 days first.